Batch pruning means removing several old screenshots from a Claude API computer use history at once. It protects prompt caching: taking out one screenshot each turn would invalidate the cache each turn. A reasonable default retains the last three screenshots and prunes every 25 turns. One case calls for a tighter schedule. Requests with more than 20 images have a stricter limit on each image's width and height, and if the screenshots exceed it, pruning must happen often enough to hold the count at 20 or fewer. On models with preserved thinking, on-demand compaction (beta) is preferred over pruning.